**Question from a test author:** I'm asserting on Claude Tag API responses after creating Bundle credentials. For `bearer`, `basic` and the Google key type, which parts of `auth` should I expect to be missing?

**Answer:** Expect each field that is marked secret to be absent:

| `auth.type` | Omitted from responses | Examples of what remains |
| --- | --- | --- |
| `bearer` | each header's `value` | each header's `name` |
| `basic` | `username` and `password` | `type` |
| `gcp_service_account_key` | `key` | `scope`, `subject` |

The `basic` row catches people out, since the username counts as a secret just like the password; some services take their API key there. Your tests can still verify header names and Google scopes. This applies to the beta Claude Tag API, which only Claude Enterprise organizations can use.